Priya, a freelance consultant, has just taken over the Klaviyo account of a pet-supply store. Several people managed it before her, and the owner asks a blunt question: what should be repaired first?

A skill named `klaviyo-account-audit`, one of 12 in the Klaviyo Skills – Automations.app plugin for Claude, addresses that question. According to the plugin's listing, it audits a Klaviyo account using sanitized settings and aggregate reports, meaning cleaned-up configuration details and summary figures. It then prioritizes fixes in four areas: flow, consent, deliverability, and reporting. The prioritizing is what matches the owner's request, since he asked for an order of work.

Priya selects "Add to Claude" on the plugin's page in the Claude plugin marketplace, then gathers the two inputs that the listing names, sanitized settings and aggregate reports, for the audit.